# Case study: taking over the hosts of an existing Claude Tag credential

Priya maintains a Bundle through the Claude Tag API, which is in beta for Claude Enterprise organizations. She wants a new secret used for `api.example.com`, so she adds a credential. The API answers with status `409` and `credential_already_exists`:

```text
another credential of the bundle has the same allowed_hosts and path_prefixes
```

Had this been a second send of the same add request, the match would usually be her own first attempt, with nothing left to do. It was her first send, so she reads the credential named in `error.details.credential_id` before touching it. It might hold a colleague's secret, which she could not restore.

After confirming that hers should replace it, she compares the types.

* **Same type:** she updates the existing credential with her secret and settings, sending `null` for every optional field that she doesn't use. If the conflict had come from updating a different credential, she could then delete that one.
* **Different type:** she deletes the existing credential and resends her request. The deletion is permanent, and the resent request can still fail with another error.

The types match, so she updates, and puts the secret in `auth` (`Auth` in C# and Go). An update that widens what a credential matches, or that changes another field of `auth`, returns `credential_auth_required` with status `400` when the secret is absent, and must be resent with it.

Neither branch works on a read-only credential. An update or a delete there returns `credential_read_only` with status `400`, and the change has to be made in claude.ai.